The README of Anthropic's Operations plugin (anthropics/knowledge-work-plugins) lists six categories of MCP (Model Context Protocol) integrations, each with example tools:

- ITSM (IT service management): ServiceNow, Zendesk
- Project tracker: Asana, Jira, monday.com
- Knowledge base: Notion, Confluence
- Chat: Slack, Teams
- Calendar: Google Calendar, Microsoft 365
- Email: Gmail, Microsoft 365

These are examples only, and the plugin's CONNECTORS.md file holds the full list of supported integrations.